Late on a Friday, an engineer at a ski resort's lift-pass vendor notices activity she can't explain around the connection Claude uses to reach the pass database, and she opens the teardown checklist to wipe everything. The checklist for removing an MCP tunnel in Claude Enterprise isn't meant for this. When a compromise is suspected, the procedure to follow is the one for responding to a compromised MCP tunnel.

A second case also calls for something other than full removal. Suppose the vendor is only retiring an old server while a newer cluster carries on serving the same tunnel. Then the right procedure is removing one cluster or host. Full removal includes archiving, which is permanent and disconnects the tunnel's clusters and hosts, so it fits only when the whole tunnel is going away.